Each quarter, the engineering manager at a logistics firm watched planned features slip because his developers were busy keeping old systems running. He wondered whether this was normal or a sign that the software needed rebuilding. Anthropic's Code Modernization Playbook offers a general rule of thumb for this question. When a team spends more than 40% of its time on maintenance activities rather than on developing new features, the playbook treats that as a clear indicator that modernization could dramatically improve productivity. For the manager, the check is to compare hours spent on upkeep with hours spent building new features and see whether maintenance passes the 40% mark. The playbook presents this share as one of several dimensions to weigh when deciding whether the investment will deliver enough value.